**Stop pasting code into the thread**

Firmware engineers at a drone manufacturer paste source files into Slack threads so that Claude can comment on them. Their platform developer wants Claude to reach the team's GitHub repositories directly, and wants a script to grant that access for every new product channel.

Claude Tag Bundles fit this need. Claude Tag is Claude working as a teammate in Slack, and a Bundle is a named set of access to an organization's tools. The Claude Tag API (beta, available only to Claude Enterprise organizations) attaches a Bundle to a channel or a workspace. It also changes the Bundle's instructions, GitHub repositories, loaded plugins, service credentials, and allowed or blocked domains. Making changes requires an Enterprise Admin API key with `write:claude_tag` in addition to `read:claude_tag`.

The script shouldn't assume every edit succeeds, because the API accepts or refuses Bundle changes according to Bundle rules and limits.